**Replacing a check-and-wait loop in a Python agent**

Priya built a deployment assistant with the Claude Agent SDK for Python. To follow a rollout, her agent runs a status check, waits a while, and runs the check again, over and over until something changes.

The `Monitor` tool removes that loop. It runs a source in the background and hands each event to Claude, which can then react without polling. Two kinds of source exist. With `command`, Monitor runs a script and treats every line on stdout as an event. With `ws`, it opens a WebSocket and treats every text frame as an event; this source needs Claude Code v2.1.195 or later.

A single Monitor call must supply exactly one of `command` or `ws`, never both and never neither. Priya's rollout script prints status lines, so `command` fits:

```python
{
    "command": "./watch_rollout.sh",
    "description": "Rollout status",
}
```